**When Claude reports that a tool can't use a hook's rewrite**

If Claude gets an error saying that a tool can't use a rewrite, check the shape of what the hook returns. The fix is to return the same output shape that the tool itself produces, which preserves the rewrite. This explicit error was introduced in Claude Code 2.1.334, released on December 1, 2026, and it applies to managed `PostToolUse` hooks.